Building an editor for the notes that a knitting-pattern agent keeps, a developer searches the IAM permission list for something named after individual notes and finds nothing.

On Claude Models on Google Cloud (Anthropic managed), those notes are memories inside a memory store. Memories and memory versions have no permissions of their own; the memory store permissions govern them. Reading the store, its memories or its version history needs `memoryStores.get`. Creating, changing and deleting a memory all need `memoryStores.update`:

```
POST   /v1/memory_stores/{memory_store_id}/memories
POST   /v1/memory_stores/{memory_store_id}/memories/{memory_id}
DELETE /v1/memory_stores/{memory_store_id}/memories/{memory_id}
```

`memoryStores.create` and `memoryStores.delete` apply to the whole store, so the editor's "new note" and "remove note" buttons use neither. All three predefined roles can read. Writing requires `roles/claude.user` or `roles/claude.admin`.